**`max_list_cost.amount` in a Managed Agents budget**

The `amount` inside `max_list_cost` states the cap of a Claude Managed Agents session budget (beta header `managed-agents-2026-04-01`). It is an integer written as a string, in the currency's minor units, so `"50"` means fifty cents and `"2500"` means $25.00. The only currency accepted is USD. Because the value remains a string and fractional cents are rejected, float rounding never touches it.

```json
{"type": "limit", "max_list_cost": {"currency": "USD", "amount": "2500"}}
```